Tom runs the largest organization in his agency's Claude for Government deployment and holds its owner role. When he tries to reach the agency-wide settings, he cannot get in, and he assumes something is broken, since he already administers hundreds of users.

Nothing is broken. Only tenant administrators can open the Claude for Government tenant admin portal, the place for settings that span the whole agency. Tenant administrators are a specific list of people, managed on the portal's Admins page, and that list is separate from any role someone holds inside an organization. Owning an organization, however large, does not put Tom on it. His owner role lets him manage his own organization's users, seats, and settings in the organization admin portal; tenant-level access requires an existing tenant administrator to add him on the Admins page.